**One of our engineers can use the Slack connector in Claude and I can't tell which role is allowing it. Where do I look?**

In a Claude Enterprise organization, go to Organization settings > Members, open the "⋮" menu on the engineer's row, and select "View effective role." This view shows the combined result of all the custom roles a member receives through groups. Its Connectors tab lists each connector's effective permission level and names the role that grants it, so you can trace Slack back to a specific role.

You can't make changes there, because the view is read-only. To change what the engineer can do, edit the roles assigned to their groups. The option appears only for members whose role is set to "Custom" and who have at least one custom role through a group.